lease-abstraction is a component of the CREparser Lease Abstraction plugin in the Claude marketplace. Its description says that it uses CREparser to abstract and review commercial real estate lease PDFs, along with amendments to those leases. The result is described as key terms, rent schedules, critical dates and risk flags, "with every term cited to its highlighted clause."